**Q: I have two MCP servers in Claude Code, `reports` and `reports__v2`. I added `disallowedTools: mcp__reports` to a subagent to hide the first one, and somehow the second one vanished too. Is that a bug?**

It follows from how the tool names are built. Tools from `reports__v2` also have names starting with `mcp__reports__`, so an entry meant for the `reports` server catches them as well. Both `mcp__reports` and `mcp__reports__*` in `disallowedTools` (the frontmatter field that removes tools from a subagent) have this effect. To withhold only the `reports` server's tools, name each one individually:

```yaml
disallowedTools: mcp__reports__run_query
```

Add the other `reports` tools to that list the same way, separated by commas.